On Claude Fable 5, thinking is adaptive and always on. Adaptive means that the model chooses how much to think, and the effort parameter steers that choice. The default effort for Claude Fable 5 on the Claude API is `high`. Adaptive thinking should not be confused with extended thinking, which is the manual mode on earlier Claude models that is controlled with `budget_tokens`.